**What actually goes inside a Claude Code plugin? I keep seeing folder names like `skills/` and `agents/` and can't tell whether they're mandatory.**

A Claude Code plugin is assembled from components: skills, agents, hooks, MCP servers and several other types. You add only the ones your plugin needs. Every component type has three things:

- **A default folder in the plugin**, such as `skills/` for skills or `agents/` for subagents.
- **An optional manifest key** in `.claude-plugin/plugin.json`, which replaces that default folder or adds to it.
- **A name the user sees**, such as `/my-plugin:review` for a `review` skill in a plugin called `my-plugin`.

So the folder names are defaults. Put files there and you need no manifest key for them; use the key when you want a different or extra location.